# Annotated code: a hand-written preview loop for Claude Managed Agents in Python

SDKs that support Claude Managed Agents event deltas (beta header `managed-agents-2026-04-01`) include an accumulator helper for the `index` bookkeeping, called `Index` in C# and Go. An application that needs its own bookkeeping can use a manual pattern that works in every language. This Python version assumes an existing `client` and `session`. The functions `show_preview`, `show_final` and `close_preview` belong to the application.

```python
previews = {}   # (event_id, index) -> text
open_ids = set()

with client.beta.sessions.events.stream(
    session.id, event_deltas=["agent.message"]
) as stream:
    for event in stream:
        match event.type:
            case "event_start":
                open_ids.add(event.event.id)
            case "event_delta":
                key = (event.event_id, event.delta.index)
                previews[key] = previews.get(key, "") + event.delta.content.text
                show_preview(key, previews[key])
            case "agent.message":
                previews = {k: v for k, v in previews.items() if k[0] != event.id}
                open_ids.discard(event.id)
                show_final(event.id, event.content)
            case "span.model_request_end":
                for event_id in open_ids:
                    close_preview(event_id)
                open_ids.clear()
                previews.clear()
```

The `previews` map is temporary. The buffered `agent.message`, sent when the model request completes, is the record, and the loop reconciles the two once per model request.

In the delta branch, `previews.get(key, "")` lets the first fragment for an index create its entry, and later fragments append to it. The message branch can look up the preview by `event.id` because the ID announced in `event_start`, the `event_id` on every delta and the buffered message's `id` are one value. It throws the preview away and renders the message content.

The last branch covers failure. When a turn errors or is interrupted, the buffered message might never come, yet `span.model_request_end` still arrives. Any ID left in `open_ids` at that point will receive no more deltas, so its preview is closed.